A support-ticket router sometimes gets prose back when the developer wants a call to her routing function every time. She plans to stop relying on prompt wording and require the call, and she wants to know what that does to her token estimate.

On the Claude API, `tool_choice` is the way to require a tool call. The setting also affects the tool use system prompt, which the API adds automatically to requests that use `tools`. That prompt has one token count for `auto` or `none` and another for `any` or `tool`. For each model with both counts listed, `any` or `tool` is the larger.

The gap varies by model. On Claude Sonnet 5 the count rises from 354 to 474 tokens, and on Claude Sonnet 4.6 from 497 to 589. She should use the `any`/`tool` figure for her model; both figures assume at least one tool.